**How can I tell which MCP tool ran and whether it failed?**

I'm debugging a Go app that uses the MCP connector on the Claude API. I need the server, tool name, arguments and error status for each call. Which fields?

**Answer:** Loop over `response.Content` from `client.Beta.Messages.New` (the connector is beta, enabled with `anthropic.AnthropicBetaMCPClient2025_11_20`) and switch on `block.AsAny().(type)`. In the Anthropic Go SDK, `anthropic.BetaMCPToolUseBlock` describes the call through `ServerName`, `Name` and `Input`. `anthropic.BetaMCPToolResultBlock` describes the outcome: `IsError` flags a failure, and `b.JSON.Content.Raw()` returns the raw result.

```go
for _, block := range response.Content {
    switch b := block.AsAny().(type) {
    case anthropic.BetaMCPToolUseBlock:
        fmt.Println("call:", b.ServerName, b.Name, b.Input)
    case anthropic.BetaMCPToolResultBlock:
        fmt.Println("result:", b.IsError, b.JSON.Content.Raw())
    }
}
```